**Q: Which supporting files ship with the report-builder skill, and what's in each?**

The report-builder skill in Anthropic's Small Business plugin (anthropics/knowledge-work-plugins) lists five reference files:

- `reference/report_spec.md` holds the spec format, with worked examples.
- `reference/data_sources.md` maps metrics to connectors and includes fallbacks.
- `reference/output_template.md` gives the exact structure for the chat summary and the workbook.
- `reference/saved_reports.md` stores report definitions and is appended to over time.
- `reference/gotchas.md` covers the failure modes that produce confidently wrong reports.

If you want to know why a summary is laid out as it is, read `reference/output_template.md`. For the question of which connector supplies a given metric, read `reference/data_sources.md`.